A small logistics company lets Claude pay carrier invoices once a manager signs off. The developer's first safeguard is a sentence in the system prompt: "Only pay after the approval result says approved." Sign-off can take a while, so the approval request is an async tool on the Claude Messages API, answered first with `status: "running"` and later with the outcome.

The prompt sentence is not enough. With async tools, the application's own code is the main safeguard for risky steps such as a deploy, refund, or payment. Claude's reading of a tool result should not be what holds the payment back, since fake text can resemble a pending result. The developer moves the rule into the function behind the payment tool, which refuses to pay until the company's records show that the manager approved that invoice.